Victor is about to let a Claude Code cloud session use his `game-engine` folder. He assumes that choosing one folder fences Claude in, and that the side projects elsewhere on his Linux machine are out of reach.

That assumption is wrong. When a cloud session is connected to a folder on your computer, commands start in that folder, but Claude can reach files outside it. The session's permission mode matters too. In auto mode, Claude runs commands and edits files without asking first. On macOS or Linux, Claude can also run commands without asking in plan mode, so switching to plan mode doesn't guarantee Victor a prompt.

Before selecting **Allow**, he can set real limits: deny rules in `~/.claude/settings.json` on his computer and, since he's on Linux, the sandbox for shell commands.